**Q: What kinds of legacy migration jobs do customers bring to LG CNS, and why do they put them off?**

Requests to LG CNS, LG Group's IT services arm, follow a pattern. Some customers need stored procedures more than 10,000 lines long moved to a modern database. Others want Oracle Forms screens rebuilt in React. Many have to retire MiPlatform, proprietary UI platforms that dominated Korean enterprise IT two decades ago and have reached end of service.

The systems are mission-critical, yet documentation is thin and engineers who understand them are scarce. Hyosup Bae, Director and Head of Build Center at LG CNS, put it this way in Anthropic's Claude Code case study: "From the customer's perspective, modernization is clearly necessary, but cost, timeline, and quality risks make it difficult to initiate."